**Q: Steps to clear "Your organization has disabled API key authentication" in Claude Code?**

Start by getting rid of the key source named in the message (shown on v2.1.169 or later), then sign in and verify.

1. When the message mentions `ANTHROPIC_API_KEY`, unset it in your current shell, delete it from your shell profile or `.env` file, and relaunch `claude`. On macOS or Linux:

```bash
unset ANTHROPIC_API_KEY
claude
```

2. When it mentions `apiKeyHelper`, delete that setting from your `settings.json`.
3. Run `/login` and sign in with your claude.ai account.
4. Run `/status` and check that the active credential is your subscription and not an API key.

The order matters, since environment variables and `apiKeyHelper` take precedence over `/login`.